**Cloud-provider sessions brought in line with first-party ones**

Hyun-woo is a platform engineer whose company runs Claude Code through Bedrock. Comparing request logs, he had seen the list of tools change partway through a conversation whenever a tool connected late, unlike in first-party sessions.

Claude Code 2.1.268 (September 10, 2026) changed Bedrock, Vertex and Foundry sessions to match first-party sessions in two ways. The system prompt began delivering environment, model and settings details as attachments. The tool list also began staying byte-stable across a conversation, meaning its contents remain identical from request to request; late-connecting tools load deferred instead of rewriting it.

For Hyun-woo, the step is to check that his teams' clients have the release, using `claude --version`. His logs for Bedrock should then show a tool list that holds steady, and the same applies to colleagues on Vertex or Foundry.